**Briefing: generating and converting documents with ONLYOFFICE Developer Tools**

ONLYOFFICE Developer Tools, a Claude marketplace plugin, is a collection of agent skills for developers who build integrations with ONLYOFFICE developer SDKs and tools. Its README lists what the plugin currently ships. Two of its skills guide calls to ONLYOFFICE Docs APIs, and both are marked v8.2.0+.

*Creating a file.* The `web-builder` skill covers the ONLYOFFICE Docs Document Builder API. This API generates documents, spreadsheets, presentations or PDFs on the server side. The caller makes a POST request that carries the URL of a `.js` builder script.

*Changing a file's format.* The `web-converter` skill covers the ONLYOFFICE Docs Conversion API, which turns a document from one format into another. Typical examples are docx to pdf and csv to xlsx. The request is again a POST, and it can be synchronous or asynchronous.

PDF appears in both descriptions, so the starting point decides which skill fits. A PDF generated from a builder script falls under `web-builder`, and a PDF made from an existing docx falls under `web-converter`.

These two are among eight skills on the marketplace listing. The other six are `apps-embed-sdk`, `apps-plugin-sdk`, `apps-ui-kit`, `doceditor`, `doceditor-integration` and `doceditor-plugins`.